**Five approval gates for Agent Skills on Claude Platform**

An Agent Skill is a directory containing a `SKILL.md` file and any bundled scripts or resources that give Claude instructions for a workflow. Adding one to an agent can make performance worse. A Skill may trigger incorrectly, conflict with other Skills, or supply poor instructions. For that reason, an enterprise should require evaluation of every Skill before it reaches production.

The approval gates cover five dimensions.

*Triggering accuracy* asks whether the Skill activates for the right queries and stays inactive for unrelated ones. A Skill that fires on every mention of a spreadsheet, even when the user only wants to discuss data, fails this gate.

*Isolation behavior* asks whether the Skill works correctly on its own. A Skill that references files missing from its directory fails here.

*Coexistence* asks whether adding the Skill degrades other Skills. The typical failure is a new Skill with an overly broad description that steals triggers from existing Skills.

*Instruction following* asks whether Claude carries out the Skill's instructions accurately. Skipped validation steps and use of the wrong libraries are examples of failure.

*Output quality* asks whether the results are correct and useful. Generated reports with formatting errors or missing data do not pass.

Each dimension measures a different thing, so a pass on one leaves the others open. A reporting Skill can activate for the right queries and still return reports with missing data, and a Skill that works alone can still take triggers from Skills that were deployed earlier.